Once an OpenTelemetry tracer provider exists, for instance one built by `sdktrace.NewTracerProvider`, Go code can pass it straight to an Anthropic client at construction time. The provider variable travels as a client option, so the choice is visible on the line that creates the client. In the Anthropic Go SDK that option is named `option.WithTracerProvider`:

```go
provider := sdktrace.NewTracerProvider(sdktrace.WithSyncer(exporter))
client := anthropic.NewClient(option.WithTracerProvider(provider))
```